Three environment choices prepare a machine for the Claude Managed Agents beta on Amazon Bedrock. First, supply an IAM role's credentials for signing requests. Second, pick a region that offers Claude Managed Agents and put it in `AWS_REGION`. Third, to have the SDK client sign with those AWS credentials, remove `AWS_BEARER_TOKEN_BEDROCK` from the environment:

```bash
unset AWS_BEARER_TOKEN_BEDROCK
```